Lena feeds support tickets from a queue into an agent, one message at a time. The run ends with only `Operation aborted`, and she has confirmed that her code never calls `abort()`.

She uses the TypeScript Agent SDK with an async generator as the prompt source for `query()`. When that generator throws, the `for await` loop throws an `AbortError` reading `Operation aborted` or `Claude Code process aborted by user`. The error doesn't include the generator's own message, so the real failure stays hidden. To see it, she wraps the generator's body in `try`/`catch`, logs the caught error and rethrows it:

```typescript
async function* ticketMessages() {
  try {
    yield* readQueue(); // her own generator
  } catch (err) {
    console.error(err);
    throw err;
  }
}
```

The logged error is the one she then fixes.